**Q: Context size, output limit and tokenizer for Claude Fable 5.2? Same for Mythos 5.2?**

Yes, Claude Fable 5.2 and Claude Mythos 5.2 share all three specs:

- **Context window:** 1M tokens. That figure is both the default and the maximum, so you start at the full size and there is no larger window to move up to.
- **Output:** the max output is 128k tokens.
- **Tokenizer:** both models use the tokenizer that was introduced with Claude Opus 4.7.

These numbers hold whether you call `claude-fable-5-2` or `claude-mythos-5-2` on the Claude API.